Marcus wants to try Notion lookups with only the product team's channel before telling the rest of the company. His plan is to save the setup now and trim down who gets it later in the week.

That order does not give him a quiet trial in Claude Tag. The first credential added for a service such as Notion from the **Claude's connectors** tab is on in every workspace and channel as soon as it is saved. Since this is the company's first Notion credential, clicking **Connect** would let Claude draw on the shared Notion pages in sales, finance and every other channel right away. To give the Notion connector narrower reach, Marcus has to work out where the new connector applies before he saves it, and click **Connect** only after that.